**Q: We won the grant. What does grant-rfp-writer have Claude do now?**

It moves to the calendar. When a grant or contract is awarded, the grant-rfp-writer skill in Anthropic's small-business plugin tells Claude to schedule three kinds of dates: every reporting date, every drawdown deadline (the deadline for drawing award funds), and every renewal date. Each goes on the calendar with lead time. The skill treats closing the file once the award is announced as a mistake. Its gotchas file explains that a missed grant report can cost the next award and sometimes claws back the current one.